The Chief of Staff Agent in Anthropic's claude-cookbooks repository sits at the center of its architecture diagram. The user connects only to this agent, and the agent has six outgoing links: a `CLAUDE.md` file that acts as its memory, a `financial_data/` directory, tools, slash commands, output styles and hooks. The Mermaid lines that define these links are:

```
User[User] --> Chief[Chief of Staff Agent]
Chief --> Memory[CLAUDE.md]
Chief --> FinData[financial_data/]
Chief --> Tools
Chief --> Commands[Slash Commands]
Chief --> Styles[Output Styles]
Chief --> Hooks[Hooks]
```